Auditing an agent's MCP tool calls does not require listing each tool by name. Hook matchers in the Claude Agent SDK can be regular expressions, so a pattern anchored to the start of the tool name catches any MCP tool named with the `mcp__` prefix. That pattern is `^mcp__`. The TypeScript options below use it on `PreToolUse`, where `mcpAuditHook` is a placeholder for your callback:

```typescript
const options = {
  hooks: {
    PreToolUse: [{ matcher: "^mcp__", hooks: [mcpAuditHook] }]
  }
};
```